The `requires_action` idle in Claude Managed Agents (beta) marks a thread that is blocked on the client, but two kinds of tool call should be answered without waiting for an idle event. Calls made with async tools get their reply at the call's own event. Calls from the threads of a dynamic workflow run, which are cross-posted to the primary thread like other subagent calls, are likewise answered as each event arrives. The reply is a `user.tool_confirmation` for an approval or a `user.custom_tool_result` for a custom tool.